**Worked example: network rules for an agent that reads two sites**

A team runs Claude against `example.com` and `iana.org` through the browser toolset, a beta feature of Anthropic's Python and TypeScript SDKs. The browser lives in a Kubernetes pod. The team already has a URL policy, the function that approves or refuses each `navigate` URL, and a driver that intercepts requests. Two holes remain: interception can't observe every request the browser sends, and the policy never learns which address a name resolves to. An egress policy, meaning outbound rules enforced by the container's network, addresses both.

The team writes three rules.

1. **Deny internal ranges.** Link-local and private addresses are blocked for IPv4 and for IPv6. The cloud metadata address `169.254.169.254` falls under this rule.
2. **Permit only the task's hosts.** Outbound connections may go to the two sites and nowhere else. The team's rules match IP addresses rather than names, so both hostnames are resolved when the container starts.
3. **Restrict DNS.** Queries may go only to the container's resolver.

The first draft expresses all of this as a Kubernetes NetworkPolicy, and a review finds what it leaves open. A NetworkPolicy is enforced outside the browser's container, as a cloud firewall is, and such rules don't see loopback inside the container. The team's browser exposes a DevTools port on loopback. With external rules alone, a page could connect to it and read the list of open tabs, together with the address that controls each one. Any other service listening on loopback is reachable in the same way.

The team keeps the three rules and records that its NetworkPolicy gives no protection for anything listening on loopback in that container.